The Verification Portal (portal.anthropic.com) is where you link a cloud account to an Anthropic organization. It accepts an AWS account, a Google Cloud project, or an Azure subscription. You identify the account in the portal, and an admin of that cloud account runs a short setup inside the cloud. What you get is a linked cloud account, and you have no way to unlink it yourself.